`code_execution_20250522` is an older, Python-only version of the Claude API code execution tool, and a migration path leads from it to the latest version. Compatibility between older tool versions and newer models isn't guaranteed to last. A developer adopting a new model should therefore check which tool versions it supports and prefer the newest one that the integration supports. The current versions are `code_execution_20250825`, `code_execution_20260120` and `code_execution_20260521`.